**Thinking summaries that arrive late in a stream**

An interface that displayed summary text live under Claude Opus 5.5 can look stalled on Claude Opus 5.6, which delivers each summary only once reasoning has ended. Everything else in the response continues to stream. To bridge the wait, add a progress indicator and have your idle timer restart whenever any event comes in, including the empty `thinking_delta` the API emits about every second while the model thinks. This timing change applies to requests that set `display: "summarized"`.